Resumable Messages (beta, header `resumption-2026-10-08`) works with models from five Claude families:

- Haiku: `claude-haiku-5-5`
- Sonnet: `claude-sonnet-5`, `claude-sonnet-5-5`, `claude-sonnet-5-6`
- Opus: `claude-opus-4-8`, `claude-opus-5`, `claude-opus-5-5`, `claude-opus-5-6`
- Mythos: `claude-mythos-5`, `claude-mythos-5-1`, `claude-mythos-5-2`
- Fable: `claude-fable-5`, `claude-fable-5-1`, `claude-fable-5-2`

The feature lets a later request continue a stopped turn by sending a resumption token.